`ant auth login --scope org:admin` is one of two ways to get the OAuth access token that the Claude API's List Federation Rules endpoint (`GET /v1/organizations/federation_rules`) requires. The other way is a workload identity federation (WIF) rule. In both cases the token must have the `org:admin` scope, and the endpoint does not accept an Admin API key in its place.

```bash
ant auth login --scope org:admin
```